**Why a token total can jump after adding API tracing**

An application that traces only with the Anthropic SDK counts Messages API tokens from one place: the `anthropic.messages.create` span of kind `CLIENT`. Its `gen_ai.usage.input_tokens` and `gen_ai.usage.output_tokens` are summed. When the API compacts a request's context, the same span's `anthropic.usage.compaction.input_tokens` and `anthropic.usage.compaction.output_tokens` join the sum.

Once OpenTelemetry tracing is also set up on the Claude API, each request gains API spans, and its tokens are reported on several spans at once. A query that adds up usage over every span now counts the same tokens repeatedly.

The remedy is to choose one side per request. For a request with API spans, the two `gen_ai.usage` attributes are summed on exactly three span names:

- `anthropic.model_request`
- `anthropic.compaction`
- `anthropic.session.outcome_evaluation`

The SDK's client span is skipped for such a request. It remains the counting point only for requests that have no API spans, so a mixed fleet needs a check per request.

Prompt caching is a separate cause of inflated figures. Tokens read from the cache and tokens written to it are part of `gen_ai.usage.input_tokens` already, and adding the cache attributes on top counts them a second time.

Even a corrected total covers only requests whose spans arrived. The Usage and Cost Analytics API counts requests without spans as well, typically within 4 hours. There, grouping by `api_key_id` breaks usage down by Developer API key, which helps to spot a leaked key.